**Q: I'm new to the k12-teacher-skills repo. When the lesson differentiation skill builds a teacher plan for an English language arts lesson, what's in it and in what order?**

The ELA reference file of the `k12-lesson-differentiation` skill, in the GitHub repository anthropics/k12-teacher-skills, fixes the order of the teacher plan (`id: teacher_plan`). It opens with a header giving the standard verbatim, the grade, the strand (RL/RI/W/SL/L), the duration, the curriculum and learner needs. The sections then run as follows:

1. Learning Objective
2. Differentiation Overview
3. Tier Design
4. Formative Check
5. Anchor Activity
6. Flexible Grouping
7. Why this works (1)
8. Why this works (2)
9. Next Steps

Each "Why this works" section gives one specific tier design choice and the reasoning behind it.